**What does "beta" actually mean for a Claude API feature?**

*Junior dev here. My lead said a feature we want is "in beta", and there's an `AnthropicBeta` import in our Java code that I don't understand. Are the two connected?*

They are. A beta feature is one made available before its general release, with two aims: collecting early feedback and testing the new functionality. To enable a particular one, a request carries that feature's beta header.

The Anthropic Java SDK represents those headers with the class you noticed:

```java
import com.anthropic.models.beta.AnthropicBeta;
```

It provides typed constants such as `AnthropicBeta.CONTEXT_MANAGEMENT_2025_06_27`, the header for context editing. You hand the value to `.addBeta()` when building the message parameters, and most beta features are then called through the client's `beta()` method.